**`stop_reason` as the field for detecting Claude Fable 5 blocks**

`stop_reason` is the response field that code should branch on to detect a classifier block, the refusal returned when a request to Claude Fable 5 appears to violate Anthropic's safeguards. Its value in that case is `"refusal"`. Logic should not be keyed on `content` or on `stop_details`. The `stop_details` object only supplies information and can be null. When it is null, the right handling is to treat the response as a generic refusal, tied to no particular category.